**How do I tell what permission level I have in Claude for Government, and who changes it if it's wrong?**

Open the Account tab and read the Role field, which shows what you are allowed to manage. It holds one of three values. User means you can use Claude without administering anything. Owner means you can manage your organization's users, seats, and settings. Primary Owner matches Owner and adds a few safeguards.

If the role shown is wrong, ask your organization's owner. The Account tab is read-only, so you can't change it there. Role describes administrative access only. How much Claude usage you get and which models you may use are set by a separate field, Seat tier.